# Lecture notes: the same output cap, opposite results

An output cap is the ceiling on tokens that a model may produce in one turn of an agent loop on the Claude API. Anthropic's measurements show a 16,384-token cap doing no visible harm in one test and great harm in another.

**Case A.** Claude Fable 5.1, at default effort, solved 94 of 100 problems from a stratified SWE-bench Pro subset at 16,384 tokens and 94 again at 64,000. Each cap had one run, on August 26, 2026, and the subset's scores cannot be compared with those of the 482-problem set.

**Case B.** On a separate internal set of about 130 repository tasks, Claude Fable 5.2 at `high`, its Messages API default, solved 19.5% and 21.1% in two runs at 16,384. It solved 77.4% at 64,000 and 78.2% at 128,000, with 133 tasks scored per cap. Cost per attempt went from $6 to $19 USD at list prices between the first two caps. On this set Fable 5.1 cost $8 and $13 USD per attempt, as billed with a 5-minute prompt cache.

**Mechanism.** Long turns on the internal set were scarce. With the cap at 128,000, the share above 16,384 tokens was 1.7% for Fable 5.2, 0.46% for Fable 5.1 and 0.56% for Claude Opus 5.5. But attempts ended by the low cap seldom passed: 20 of 226, 9 of 117 and 1 of 66, respectively.

**Method.** The internal tasks ran in a plain API agent loop with one attempt each, and safety refusals counted as failures. For Fable 5.2 and Opus 5.5, reaching the cap ended the attempt. Different versions of the grading code scored those two models, and their 64,000 and 128,000 results are single runs.